**`BetaCompact20260112Edit` in the Claude API Rust SDK**

`BetaCompact20260112Edit` is the context management edit that turns on compaction, a beta feature, in the Claude API Rust SDK. It is added to a `BetaContextManagementConfig` with `add_edit()`, and that config is passed to the request's `context_management()` setter. The request also needs the `compact-2026-01-12` beta header and is sent through the beta messages client.

```rust
use anthropic::types::beta::messages::{
    BetaCompact20260112Edit, BetaContextManagementConfig, BetaMessageParam, MessageCreateParams,
};

let params = MessageCreateParams::new("claude-opus-5-6", [BetaMessageParam::user("Hello")], 16000)
    .add_beta("compact-2026-01-12")
    .context_management(BetaContextManagementConfig::new().add_edit(BetaCompact20260112Edit::new()));
let message = client.beta().messages().create(&params).await?;
```